**Is a streamed tool input always valid JSON?**

*I've assumed tool inputs from the Claude API always parse. Having enabled eager input streaming, can I keep passing them straight to my tool?*

Don't rely on that assumption here. With eager input streaming, also called fine-grained tool streaming, your app receives a user-defined tool's input while the model is still writing it, and that input can arrive as invalid JSON. Your code has to account for that case before it runs the tool.

Be careful with early effects too. Anything shown early should be limited to actions that can be undone. A draft preview that you can clear fits that limit, and a step you can't reverse does not.